Working from the inside out makes a Claude Message Batches API submission easy to read in Java. First come the message settings (model, token limit, prompt), then a request that pairs those settings with an ID, then the batch that contains the request. The Anthropic Java SDK gives each layer a builder: `BatchCreateParams.Request.Params.builder()`, `BatchCreateParams.Request.builder()` and `BatchCreateParams.builder()`. Passing the outer object to the SDK client's `client.messages().batches().create(...)` returns a `MessageBatch`.

```java
BatchCreateParams.Request.Params settings = BatchCreateParams.Request.Params.builder()
    .model("claude-opus-5-6")
    .maxTokens(16000L)
    .addUserMessage("Write a title for this article")
    .build();

BatchCreateParams.Request request = BatchCreateParams.Request.builder()
    .customId("request-1")
    .params(settings)
    .build();

MessageBatch batch = client.messages().batches().create(
    BatchCreateParams.builder().addRequest(request).build());
```